**Q: I run operations at a small charity. Is the Claude Academy nonprofit hiring tutorial written from a recruiter's point of view, or would it match my job?**

It should match closely. The person at the center of "Hire and onboard a new team member with Claude" is an operations manager who has an open seat for a development associate. She works in Claude Cowork to fill that seat and then to bring the new associate on board. Claude puts together her hiring packet, and after she has made the hire, Claude plans the associate's first 90 days. The operations manager makes the hiring decision herself, while Claude handles the materials and planning around it.